**Q: We trace Claude Code traffic, and my understanding is that you can't tell which subagent made a given API request. Is that still so?**

A: No, that changed in Claude Code 2.1.139. Since that version, API requests from subagents carry two headers: `x-claude-code-agent-id` and `x-claude-code-parent-agent-id`. The same kind of identifiers appear in OpenTelemetry (OTEL) data, where `claude_code.llm_request` spans include `agent_id` and `parent_agent_id` attributes. You can therefore read an agent ID and a parent agent ID either from the request headers or from the spans in your traces.